**Handover memo for the operations team taking over EFS customer management**

You are inheriting the day-to-day work for customers who get Enterprise Frontier Safeguards (EFS) through our platform, which runs on Claude Platform. Four duties come with it.

**Acting on status.** Each customer's user profile carries `programs.efs.status` (`Programs.Efs.Status` in C# and Go). A value of `rejected` means their traffic has to leave EFS. Should an EFS feature we use show `inactive` while we have not taken away the customer's eligibility mark, raise it with our Anthropic account team. Neither response applies to a customer on zero data retention (ZDR) instead of EFS; for them, go by the rules for stopping ZDR.

**Keeping the eligibility list current.** Look for a new version and use it when deciding on customers we haven't marked. Don't offboard an existing customer merely because a newer list omits them. Eligibility at the point we first served them with EFS carries forward, unless Anthropic instructs otherwise.

**Attributing Access Transparency records.** Start with the record's `user_profile_id`. Where that is missing, `resource_details.id` holds a message ID that you can match against the log of message IDs we keep. If both fields are absent, the record identifies no customer.

**Watching keys and buckets.** Claude Platform lets us subscribe to encryption key events and customer-owned storage events, which supplement the email Anthropic usually sends our organization when a customer's key or bucket fails. There is no platform-specific recovery path: the ordinary steps for a failed key or failed bucket apply.